A junior copywriter, Leila, has two jobs before Friday for a food-delivery client's Snapchat campaign. One script for a phone-screen ad exists but has a weak opening line, and a second ad has not been written at all.

Both jobs suit `snapchat-ads-creative-direction`, which comes with the Snapchat Ads – Automations.app plugin in the Claude marketplace. The skill drafts or reviews Snapchat Ads creative, hooks, scripts and format choices for mobile-first ads. Because it can do either, Leila can use it in two ways. For the existing ad, she asks for a review of the script and its hook, the opening meant to catch attention. For the unwritten ad, she asks for a draft, including a hook, a script and a format choice. She gets the skill by adding the Snapchat Ads – Automations.app plugin to Claude from its listing.